**`allowedWorkspaceFolders` entries with `%VAR%` (Claude Desktop)**

`allowedWorkspaceFolders` got new handling for variables in read-only entries in Claude Desktop v3.6556.1 (2026-10-22). When such an entry contains an unset or unsupported `%VAR%`, or any `%VAR%` on SSH hosts, the folder holding the variable turns read-only. For `~/Work/%X%/a`, that folder is `~/Work`. If the variable starts the entry, every allowed folder turns read-only. Another system's variable, such as `%APPDATA%` on macOS or SSH, is still ignored.